The pair `redacted_at` and `redacted_by` belongs to memory versions, the immutable snapshots of stored text files in Claude Managed Agents memory stores (public beta). A version carries these two fields once it has been redacted, meaning its content was scrubbed. They sit beside `created_by`, the actor object for the original change, which redaction does not remove. A redacted version therefore identifies two parties: the one who changed the memory and the one who later redacted the snapshot.